When a Windows application built on the Zoom Meeting SDK needs an AI-written summary of a meeting, one AI Companion feature covers that purpose and produces a summary document as its asset. That feature is identified as `SMART_SUMMARY`. According to the Windows AI Companion guide in the partner-built Zoom plugin for Claude, part of Anthropic's knowledge-work-plugins repository, starting it requires host privileges, a meeting already in progress, and the feature enabled in Zoom account settings.